**An extra line on the Claude bill**

While reconciling expenses, Lars, a self-employed architect on Claude Max, notices charges from Claude beyond his usual subscription fee. He recalls paying to keep working past his limits during a competition entry.

Those charges are for usage credits, the pay-as-you-go option on paid Claude plans (Pro, Max, and Ultra). Usage credits are charged separately from the subscription and appear as additional charges on the bill. The usage they cover is billed at standard API rates, listed at claude.com/pricing#api.

When budgeting future projects, Lars should check that pricing page again, because prices and plans are subject to change at Anthropic's discretion. To keep the extra line predictable, he can open **Settings > Usage** and click "Adjust limit" to set a monthly spend limit.